# How to List One Branch of a Memory Store with Terraform

These steps use the `anthropic_beta_bedrock_memories` data source from the Anthropic Terraform provider (`anthropics/anthropic`, in public beta) to list only part of a memory store.

**Step 1. Name the store.** Set `memory_store_id` to the `memstore_...` ID of the store. The data source requires nothing else, and without a prefix it lists the whole store.

**Step 2. Choose a prefix.** Set `path_prefix` so that only memories whose path starts with it are returned. End the value with `/`, because the trailing slash is mandatory. Matching works on whole path segments: `/notes/` picks up `/notes/todo.md` and leaves out `/notes-archive/todo.md`.

**Step 3. Check the prefix for sensitive text.** The value of `path_prefix` appears in request URLs. Keep secrets and personally identifiable information out of it.

**Step 4. Decide how deep to go.** The `depth` argument controls how far below `path_prefix` the listing reaches. Left at its default of `0`, it returns every memory below the prefix. Set to `1`, it returns only the direct children, and memories that sit deeper are grouped into items of type `memory_prefix`.

The block below lists the direct children of `/notes/`:

```hcl
data "anthropic_beta_bedrock_memories" "notes" {
  memory_store_id = "memstore_..."
  path_prefix     = "/notes/"
  depth           = 1
}
```

Removing the `depth` line restores the default and lists everything under `/notes/`. Removing the `path_prefix` line as well widens the listing to the entire store.